`/code-review` without the `ultra` argument treats everything after the effort level and flags as the review target. Claude Code applies this rule even when the remaining text starts with another command name:

```text
/code-review /fix-issue 123
```

Here `/fix-issue 123` is passed as target text. Claude Code doesn't load `/fix-issue` as a second, stacked skill alongside the review. A target can be a pull request number, a branch name, a file path or a Git revision range.